Protecting three workspaces with your own encryption key does not call for three separate keys, because Anthropic lets several workspaces share one. The unit being protected is still the workspace. This workspace-level scope applies if you use Claude Models on Google Cloud (Anthropic managed), Claude Platform on AWS, or Claude Platform. The feature in question is customer-managed encryption keys (CMEK), in which a key you keep in your key management service encrypts the data keys guarding your stored data.